A quality assurance lead worries that an AI tool can write plenty of code but cannot by itself keep thousands of screens and endpoints consistent. LG CNS treated choosing a model as only half the equation for this reason. Its enterprise customers expect security, compliance, testing and uniform quality across thousands of APIs and screens, not just generated code. To deliver that, the Build Center, LG CNS's 200-engineer technology delivery organization, built an engineering orchestration layer around Claude Code, which is called a harness. The harness connects six activities: legacy analysis, business logic extraction, code generation, testing, verification and quality management. Code generation is one stage among them, with analysis and checking tied into the same flow.